**`forceLoginOrgUUID` in a Claude Desktop profile**

`forceLoginOrgUUID`, set to your Claude organization's ID in a machine-scoped Claude Desktop profile, stops users from moving a device to another organization's admin console configuration by signing in. It is part of controlling which configuration the app uses. Place your inference provider keys or bootstrap keys in that same profile, or set up the inference provider in the admin console. Once the profile is deployed, Claude Desktop no longer reads the configuration that users applied, which includes its inference provider and its other settings.